# Timeline of Owner Checkpoints in the canva-creator Boutique Example

The canva-creator skill in Anthropic's small-business plugin has a worked example in which Claude builds a social campaign for a sample boutique, Bloom & Thread. The owner is consulted at every stage, in this sequence.

**First checkpoint: the calendar (Stage 1).** Claude presents a posting calendar listing each post's date, channel, theme, asset type and caption angle. The owner approves it but asks for the Jun 11 post to move to Jun 12. That change is made before Stage 2 begins.

**Second checkpoint: the template (Stage 2).** On the Canva Pro/Teams path, Claude names the three square-post templates it found in the owner's Canva library and asks which to use. The owner picks "Boutique Square - Cream".

**Third checkpoint: the previews (Stage 2).** Claude creates design shells, which are designs still waiting for product photos and text, and supplies links to them. After filling them in within Canva, the owner returns the design IDs, and Claude exports PNG previews. The owner answers, "These look great. Go ahead."

**Fourth checkpoint: the captions (Stage 3).** Each social post gets its own caption in the warm, conversational voice that the brief specifies. The owner approves with one edit: "Jun 4 caption — add the price at the end. 'USD 88, link below.'" The caption is updated before anything is staged in HubSpot.

**Last checkpoint: the closing message (Stage 4).** Claude sends the HubSpot campaign link and explains that posts will publish automatically on schedule, although any of them can be cancelled or edited in HubSpot before it goes out. The message ends with a question: "Anything to change before we're done?"